Eleven models on one platform and thirteen on another: the gap comes from Claude Mythos 5.2 and Claude Mythos 5.1. Amazon Bedrock (bedrock-runtime) includes both among the models that can navigate and interact with webpages through the Messages API, which brings its total to thirteen. Claude Platform on AWS stops at eleven, since its list holds no Claude Mythos version. The capability being compared is the browser use tool, declared in a request as `browser_toolset_20260801`.